**Is there an official walkthrough for building a support bot on the Claude API? I'd like something more realistic than a hello-world chat.**

Yes. Anthropic publishes a customer support agent guide for Claude Platform that builds a chatbot around a car insurance company. The bot does three things: it answers questions about the company's products, it keeps the conversation on the subject of car insurance, and it produces quotes through tool use, meaning Claude asks to call an external function (here a quote generation API) with details gathered from the customer. The guide starts with planning work, such as deciding whether Claude fits your support process and breaking the conversation into tasks, before any building happens.